# Cutover plan: gates for moving an MCP server to a grant

This plan suits a self-hosted Claude Managed Agents deployment where an agent has been calling an MCP server with a supplied secret stored in a vault. The replacement is a `wag` credential, which uses a workload authorization grant (beta) so that the server gets an OAuth access token for each agent.

**Gate 1: the grant works alone.** Start a session with only the vault that holds the `wag` credential and ask for an MCP tool, confirming the tool call if it waits. Pass when the events contain `agent.mcp_tool_result` with the tool's answer.

**Gate 2: no vault means no credential.** Repeat without a vault. Pass when a `session.error` event shows `no credential is stored` for the MCP server's entry.

**Gate 3: refusals happen.** Continue in order with an agent that the authorization server doesn't know, then with the allowed agent and a test vault that adds only an existing scope the agent can't have. Check both session IDs in the servers' logs.

**If a gate fails.** Correct the cause, let 5 minutes pass, and start over from gate 1 with new sessions. Agents don't rely on the grant until the whole sequence passes.

**Not a gate.** The validation endpoint for OAuth credentials answers a `wag` credential with a `400` error, because it can't test that type.

**Gate 4: retire the old secret.** Once nothing uses it, revoke it where it was issued and delete its credential. Archiving isn't a substitute, since it can leave a secret stored.